**Decision guide: links and campaigns in a Zoom virtual-agent Android integration**

These questions follow the Android troubleshooting advice in the virtual-agent skill of the Zoom plugin, a partner-built Claude plugin in Anthropic's knowledge-work-plugins repository. They sort three symptoms by what the developer sees in the WebView build.

**Is the integration opening links mainly through the `openURL` command?**
The skill calls this path deprecated and says to avoid relying on `{"cmd":"openURL"...}` as the primary flow. Two mechanisms are preferred in its place, an anchor or a `window.open` call. Whichever is chosen should be combined with a native interception policy.

**Do links open, but in the wrong context?**
Check whether both required pieces exist. The skill tells developers to implement `shouldOverrideUrlLoading` and to implement multi-window behavior as well. Then check how `_self` and `_blank` are handled, since the guidance is to distinguish these two paths explicitly.

**Does a campaign work on web and fail on mobile?**
For this symptom the skill points at configuration rather than link handling, and it names two verifications:

1. The campaign's targeting includes mobile.
2. The WebView build uses the same API key and environment pair.

The first two questions concern how a link is opened and where it lands, so a developer who moves away from the `openURL` command can review them together. The campaign question can be answered separately by inspecting the targeting and the key and environment values.